**Letting the app register its own OAuth client**

An administrator who wants Claude Desktop on 3P (third-party) to register an OAuth client for a remote MCP server by itself uses dynamic client registration. To pick scopes, the `managedMcpServers` entry takes an `oauth` object limited to `scope`, `appendOfflineAccess` and `additionalRedirectReferrerHosts`, in any combination:

```json
"oauth": { "scope": "<scopes>" }
```

With no scopes to choose, the plain form is `"oauth": true`. Its equivalent, `{"mode": "dcr"}`, cannot hold any additional member.